**Q: Our Claude-based persona has a solid role description, but I worry about it slipping when users ask something awkward or unexpected. Is there a prompting approach for that?**

Yes: prepare Claude for the scenarios it may meet. Write a list of common situations into your prompts, and give the response you expect for each one. This "trains" Claude to handle diverse situations without breaking character. The word is in quotation marks because the technique is a matter of prompt content.

For a company assistant, one entry might look like this:

```text
- If unclear on a doc: "To ensure accuracy, please clarify section 3.2..."
```

Start from the situations your users commonly raise, and phrase each expected response in the character's voice. The list works alongside a system prompt that defines the role and personality.